**The 31-day limit on a token usage range**

One request to the Claude API's Get Token Usage By Dimension endpoint (beta, `GET /v1/organizations/analytics/usage`) covers 31 days at most, and possibly fewer when `group_by[]` contains `claude_project_id` or a tag. If no end is given, the range stops at the current time or 31 days after `starting_at`, whichever comes first. The parameter that closes the range, exclusively, is `ending_at`. It becomes mandatory with `time_bucket_width`, and Project or tag grouping can also make it mandatory.

```
starting_at=2026-03-01T00:00:00Z&ending_at=2026-03-08T00:00:00Z
```